Suppose a Go application on the Claude API must be able to say no when Claude asks to send an email. If the loop that iterates over the conversation is the developer's chosen place for that veto, the veto will not work with the SDK's automatic helper. That helper always runs what Claude requested and appends the assistant message and tool results itself. It is the beta tool runner, `BetaToolRunner`, from the Go SDK's `toolrunner` package, and with it an approval check belongs in the handler function of the tool.